**We've always built 6×6 sensitivity grids at my shop. I figured Claude's LBO skill would accept those too?**

It wouldn't pass them. Anthropic's lbo-model skill, in the model-builder plugin of the financial-services repository, requires odd dimensions for sensitivity tables, 5×5 or 7×7, so that the grid has a true center cell. Row and column axis values must be symmetric around the base case, in the pattern `[base-2Δ, base-Δ, base, base+Δ, base+2Δ]`.

With that layout the center cell represents the base case, and its output must equal the model's actual IRR/MOIC. The match confirms that the table is wired correctly. The checklist also has the center cell highlighted with medium-blue fill `#BDD7EE` and bold font.